**Job's still going but has interim output. My last message has its initial `status: "running"` block, and I dropped Claude's reply. How do I get the output across?**

Leave that block untouched. With async tools on the Messages API, output doesn't belong in a call's first running result, and a message can hold only one result per call, so after a left-out response there's no place for the interim output yet. You have two options:

1. Keep waiting, and include the new output in the call's final result.
2. If Claude needs it sooner, send the request again as it stands. After Claude responds, deliver the output as a late result, meaning another `tool_result` block for the same call in a later message.